Skills and commands are two kinds of component in the plugins of Anthropic's anthropics/knowledge-work-plugins repository. Skills encode domain expertise, best practices and step-by-step workflows, and Claude draws on them automatically when they are relevant. Commands are explicit actions that the user triggers, with `/finance:reconciliation` and `/product-management:write-spec` as examples.